**Do I have to write both sides of MCP?**

A developer starting a Model Context Protocol (MCP) project generally does not need to write both ends of the connection. In most real-world work, the job is either the part that offers functionality, which is the MCP server, or the part that lets an application talk to such a server, which is the MCP client. Seeing both built in one project, as happens in the Claude Academy course "Building with the Claude API", is a teaching choice meant to demonstrate their interaction.